The ZDR status of memory stores in Claude Managed Agents is "Not eligible." ZDR stands for zero data retention, and memory stores are the beta feature that keeps an agent's information from one session to the next. A single exception is defined: self-hosted Managed Agents under Legacy ZDR. Managed Agents sessions are stateful resources, and their transcripts persist until you delete them.